**Questions and answers on the scope of Claude's legal tools**

*Which tools in Anthropic's legal industry release deal with deadlines?*
Several do, each for a different user. The Employment Legal plugin covers leave deadlines, together with hires, terminations, worker classification, investigations, and policy drafting with state-specific rules. Privacy Legal prepares responses to data subject access requests (DSARs) within statutory timelines. Legal Clinic tracks deadlines alongside client intake, case memos, and the supervisor review queue.

*Is any of this for a nonlawyer facing a licensing board?*
BoardWise is. It is an MCP connector, a link between Claude and outside software, rather than a plugin. Licensed professionals with a state board matter use it to understand deadlines, navigate the situation, and draft structured response letters suited to their jurisdiction.

*Do Privacy Legal and AI Governance Legal overlap on assessments?*
Both touch them. Privacy Legal triages privacy and data protection impact assessments (PIAs and DPIAs), reviews data processing agreements (DPAs) against a playbook, and flags where practice departs from written policy. AI Governance Legal runs impact assessments, sorts AI use cases against governance tiers, reviews vendor AI terms, and can draft a starting AI policy.

*Where does open-source compliance belong?*
IP Legal handles it, along with DMCA takedowns, trademark clearance, freedom-to-operate triage, invention disclosure screening, and drafting or answering cease-and-desist letters.

*How are community-built skills checked?*
Legal Builder Hub, which finds and installs such skills from public registries, performs a security review, a license check, and a freshness check at every install and every update.

*What is offered to students?*
The Law Student plugin provides Socratic drilling, case briefs, IRAC (issue, rule, application, conclusion) grading, and bar preparation that includes jurisdiction-specific distinctions.